**Scope union in MCP step-up authorization**

The scope union is how a Model Context Protocol (MCP) client determines the required scopes in step 2 of the step-up authorization flow, the procedure for getting a broader access token. Per the 2026-07-28 authorization specification, the client combines its previously requested scope set with the scopes named in the current challenge. The union keeps previously granted permissions intact when servers emit per-operation scope challenges as described in RFC 6750 Section 3.1.